`videosdk-web` is Zoom's NPM package for custom video, published at github.com/zoom/videosdk-web as part of the Zoom Video SDK. Two related official repositories accompany it: `videosdk-web-sample` is the Web Video SDK sample, and `videosdk-web-helloworld` is a minimal hello world. The Zoom plugin in Anthropic's knowledge-work-plugins repository lists all three, with 56, 137 and 4 stars respectively.